The tres-recon-gaps skill, part of the TRES Finance plugin for Claude Code, starts its gap-resolution actions from the chat. The user copies a prompt from the HTML dashboard that the skill generates and pastes it into the Claude chat. The skill tells Claude to execute the matching GraphQL mutation immediately on receiving such a prompt. No further confirmation is needed, because the user already chose the action in the dashboard.